**Q: Why bother with a subagent review in Claude Code? Surely the agent that wrote my code understands it best, so I should just ask that one to re-read it.**

For finding mistakes, distance from the work is the advantage. In Claude Code's built-in adversarial review, Claude spins up a fresh subagent, one that had no role in constructing the code or other work product, and that subagent reviews it from a new perspective. Because it was not involved in building the output, it is more likely to catch errors or dangerous assumptions. Note the wording "more likely": the step improves the odds of spotting a problem, which is different from a guarantee. Ask Claude to use a subagent for the review when you want that independent read.